Two of Amara's cloud sessions work on a mobile game, one on the engine and one on level data, and they pass notes back and forth. Her TypeScript Agent SDK viewer should show which notes were confirmed as coming from her own group of sessions.

The signal is in the message's `origin`: `kind: "task-notification"` with `subkind: "peer-send-message"`, available in Claude Code v2.1.224 or later. It marks a message that another of her sessions sent with `send_message`, the server-side tool that cloud sessions use to message each other, and it appears when Anthropic servers verified that both sessions belong to the same private group of sessions.

A `send_message` delivery that the servers didn't verify in that way gets no subkind, so her viewer shouldn't badge it as verified. The cross-session `SendMessage` tool is a separate mechanism and doesn't produce this value.